While writing architecture notes for a pub-quiz question generator, a developer reaches the row "What happens to old runs?" and types "gone when the job ends". A teammate asks whether that is true.

It isn't for Claude Managed Agents (beta), on which the generator runs. Sessions are stateful resources, and their transcripts persist until you delete them. Last month's quiz sessions still have their transcripts unless someone has deleted them, so removal is a step the team has to take itself.

The same notes have a row for zero data retention (ZDR). Managed Agents is not eligible for ZDR, with one exception: self-hosted Managed Agents under Legacy ZDR. The developer corrects both rows to read "transcripts persist until deleted" and "not eligible for ZDR, except self-hosted under Legacy ZDR".